**Our files carry Microsoft Purview labels. With Send file content left off, is there anything for the server to decide on?**

There is: the labels themselves. File checks, a beta part of Claude Enterprise Inference hooks that applies with **Check files** on, send your AI security server a file frame holding the file's metadata and sensitivity labels. The server can allow or deny the upload by its Microsoft Purview sensitivity labels (MIP labels) without anyone turning on **Send file content**, the setting that adds the whole file to the frame.

Keep the coverage limit in mind. File checks apply to only some uploads on claude.ai, so a label rule won't see every upload.